Marta builds websites for small restaurants, and she wants her setup to catch a few things she never wants Claude to do in her projects. She has heard that this means writing hooks, and she doesn't want to spend an evening editing JSON.

The hookify plugin, published in Anthropic's GitHub repository anthropics/claude-plugins-official, is meant for this case. It makes it easy to create custom hooks that prevent unwanted behaviors. Marta doesn't edit `hooks.json` files. She writes a simple markdown configuration file that defines a pattern to watch for, followed by a message. A complete rule looks like this:

```markdown
---
name: warn-dangerous-rm
enabled: true
event: bash
pattern: rm\s+-rf
---

⚠️ **Dangerous rm command detected!**

This command could delete important files. Please verify the path.
```

She saves each rule as `.claude/hookify.{rule-name}.local.md`.